Stripe's Claude Code deployment covered 1,370 engineers, according to Anthropic's customer case study of the company. Claude Code, Anthropic's command-line coding assistant, was enabled company-wide at Stripe rather than for selected teams. The rollout used a zero-configuration setup, meaning the tool works immediately on every developer's machine without the engineer having to configure it first.